**Q: I use Claude for brainstorming all the time. My guess is the discernment-nudge skill stays quiet there unless Claude starts telling me which idea to pick. Have I got that right?**

Yes, that matches how the skill draws the line. The discernment-nudge skill in Anthropic's anthropics/skills GitHub repository says pure brainstorming usually doesn't need a nudge, meaning the short list of follow-up questions appended to an answer, because the user is the judge of the ideas. The skill treats this as a boundary call. If a brainstorm shades into concrete recommendations, such as "go with option B because…", the recommendation part can merit a nudge even though the brainstorm didn't.